**What do users keep and lose if we put Claude Desktop on "Chat only"? Our developers are nervous about Code.**

Your developers can relax: Code sessions are unaffected. In Claude for Government, when **Claude Desktop home** is set to **Chat only** and users run a current version of Claude Desktop, they retain Chat but without Advanced file analysis, and they lose Cowork, the app's agentic workspace. The app neither downloads nor starts the virtual machine those two features rely on, and it doesn't show these users the **Additional setup needed** card. Without the virtual machine, Claude also can't read Word, Excel, or PowerPoint attachments in Chat. A tenant administrator or organization owner sets the option under Product availability.